**Q: Can I find out what kinds of artifacts our organization creates in Claude each day?**

Yes, through Get Artifact Activity in the Claude platform's beta organization Analytics API:

```
GET /v1/organizations/analytics/artifacts
```

It returns artifact-creation activity for a given day, broken out by MIME type. Each `BetaAnalyticsArtifactActivity` row covers one (`artifact_type`, `is_shared`) bucket: the canonical MIME type, which has 8 values including `other`, crossed with shared versus private. The response is the full set of non-empty buckets, not a ranked or paginated list. Claude Code and Cowork artifacts report under `text/html` and are counted from 2026-08-17 onward; earlier days contain claude.ai chat artifacts only.